Month-over-month growth of 50% or more raises the question of whether it is realistic or caused by a data issue. Segment percentages can be tested by seeing whether they add up to roughly 100%, and an average can be judged against what the analyst knows about the underlying distribution. These three tests are among the magnitude checks for key numbers in the `/validate-data` skill of Anthropic's Data Analyst plugin.